A rendering function in a chess-study coach labels every thinking block "Claude's reasoning". Some of those blocks read like "Found three games with this opening, loading the most recent next", which is not reasoning at all.

Two different things can sit between tool calls. Interleaved thinking is Claude's reasoning at those points. Progress updates are short notes for the person watching the agent, on what was found and what happens next. A single response from a supported model such as Claude Sonnet 5.6 can contain interleaved thinking, progress updates, or both.

For a status line without reasoning, the developer sets `thinking.display` to `"updates"` on the Messages API and sends the beta `thinking-display-updates-2026-08-18`. That value fills in the updates and leaves the reasoning blocks empty, so any thinking block with text can be shown to the player as status.